To react to page fetches in Claude Code from a settings file other than managed settings, match the `WebFetch` tool with a `PreToolUse` or `PostToolUse` hook. A hook on subagent start or stop won't fire from such a file when the built-in `web-fetch` subagent runs. For that subagent, Claude Code runs `SubagentStart` and `SubagentStop` hooks only if they come from managed settings.